No software has to be pushed to members' devices for a Claude Enterprise organization to have its governed requests inspected by its AI security server, the HTTPS service that allows or denies them. The check sits on Anthropic's servers, between the moment a request departs the client and the moment the model runs. Because of that position, it applies uniformly to each governed request, whichever of the organization's Claude products sent it. The server-side mechanism is Inference hooks; its beta file checks are narrower and reach just some claude.ai uploads.